**Q: Checking my reading of anthropics/commerce-agents: business rules like pricing and quantity belong in my backend, and the gates do something else. Have I got that right?**

You have. The reference architecture divides enforcement in two. Eligibility, pricing, inventory and quantity rules are enforced in the backend, which is the class a deployment implements: `StorefrontBackend` for a shopping agent or `MerchantBackend` for a merchant agent. The gates have a different job, checking provenance and caps, and the commerce-trust-safety skill is the reference for them. The commerce-architecture skill in the commerce-builder plugin adds a related warning: do not enforce a cap or a permission in prompt text alone, because it belongs in the executor or the backend.